**Head of the page or style sheet? Choosing a home for Claude button rules**

One question settles where the styling for a "Sign in with Claude" or "Link your Claude organization" control lives: does the page's Content Security Policy permit inline styles? If it does, the developer pastes the whole `<style>` block into `<head>`. If it doesn't, the developer copies the rules out of the block and into the site's own style sheet. The rules in both cases are the Button CSS, built around the `.claude-button` class, for Claude Platform OAuth, a Beta Service that might not be suitable for production use.